Amara administers the shared configuration for her game studio's remote coding sessions. She wrote one long script that installs a compiler toolchain, downloads assets, and builds dependencies, and it takes about twelve minutes. She expected it to be cached after the first run, but it never was.

Every Claude Code cloud session runs in a cloud environment, the saved configuration that controls network access, environment variables, and setup scripts. A setup script is cached only when it finishes in roughly five minutes. At twelve minutes, Amara's script is well past that threshold, so it doesn't qualify for caching.

To get the benefit of caching, she needs to cut the script's running time to about five minutes or less, for instance by removing steps that most tasks don't need. This limit is separate from the default timeouts on commands Claude runs and on SessionStart hooks, which can be changed.